**Q: I'd like to set up context editing that clears tool uses in my C# agent on Claude. What does the config look like, and must I fill in every threshold?**

Context editing is a beta feature in the Claude C# SDK, so use `client.Beta.Messages.*` and the `Anthropic.Models.Beta.Messages` types. Set `ContextManagement` to a `BetaContextManagementConfig` whose `Edits` list holds a `BetaClearToolUses20250919Edit`, and include the beta flag:

```csharp
Betas = ["context-management-2025-06-27"],
ContextManagement = new BetaContextManagementConfig
{
    Edits = [new BetaClearToolUses20250919Edit
    {
        Trigger = new BetaInputTokensTrigger(30000),
        Keep = new BetaToolUsesKeep(3),
        ClearAtLeast = new BetaInputTokensClearAtLeast(5000)
    }]
},
```

You can omit any of the three settings: `Trigger`, `Keep` and `ClearAtLeast` are all optional. Each has its own type. `Trigger` takes a `BetaInputTokensTrigger`, `Keep` takes a `BetaToolUsesKeep`, and `ClearAtLeast` takes a `BetaInputTokensClearAtLeast`.